Visitors using a museum's chat guide get opening hours without trouble, but ticket questions fail. The agent's permitted list holds only `www.example.com`, and the ticket pages live at `tickets.example.com`.

The guide runs on Claude Managed Agents, where a domain in a web tool's `allowed_domains` or `blocked_domains` list covers itself and its subdomains. Coverage goes downward only. `example.com` covers `docs.example.com`, while `docs.example.com` covers neither `example.com` nor the sibling `api.example.com`. The `www.` prefix has no special status: it is an ordinary subdomain, so `www.example.com` leaves out the ticket host and the bare domain. A `web_fetch` call outside its list returns an error result naming `url_not_allowed`.

Listing the bare domain in the `configs` entry of `agent_toolset_20260401` covers the bare form, the `www.` form and the ticket host:

```json
{ "type": "web_fetch", "name": "web_fetch", "enabled": true, "allowed_domains": ["example.com"] }
```